# Troubleshooting: status messages on a widget made with Claude for iOS

Custom widgets are Home Screen widgets that Claude builds in a chat for iPhone or iPad. They are in beta on the Pro, Max, and Ultra plans and need iOS 26.4 or iPadOS 26.4 or later. When one stops showing fresh content, its message usually points to the cause.

**"Update in Claude"**
One cause is time away from the app. A widget can stop getting new content after about seven days without the Claude app being opened. Open the app at least once a week if the widget uses a connected app, Claude, or your location, or gets its content from a scheduled task or a chat. Location readings stop after seven days. The scheduled task behind a stalled widget may keep running until you delete it.

**"Daily limit reached"**
The widget has used its allowance of 30 requests to Claude a day. That cap applies to each widget on each device. It sits alongside your plan's usage limits, which count every answer the widget gets from Claude, as well as making or changing a widget.

**"Usage limit reached"**
This message is about your plan rather than the 30-request cap. A widget that asks Claude shows it when you have passed your plan's usage limit and have no usage credits to draw on.

**"This widget isn't available for this account"**
Your plan doesn't include widgets. After a move to such a plan, the message appears the next time you open the Claude app. Check what happens to the widget's scheduled task: on a new plan without scheduled tasks, it is saved but won't run. On a plan that has them, delete the task under Scheduled.